**Measuring how often work gets saved as files**

Yuki, an operations lead at a publisher, wants to know how often staff take finished work out of Claude as files. She finds the activity `claude_artifact_exported` in the Compliance API feed (`GET /v1/compliance/activities`).

It is recorded when:

- a person exports a Claude Docs document from its page on claude.ai;
- a person saves a file from an artifact's page;
- a person sends a Claude Docs, Sheets or Slides file to Google Drive;
- Claude, or an artifact's code, exports a document through the Claude Docs connector.

Two limits affect her chart. A single export can record more than one activity, and some exports by an artifact's code are not recorded at all. Yuki therefore labels the number "export activities" rather than presenting it as an exact count of exports.